# Decision guide: keeping Claude out of a folder in Claude Desktop on 3P

Claude Desktop on 3P (third-party) has managed keys that narrow folder access. The right choice depends on the goal.

**Claude should see a folder but not edit it.** List it in `allowedWorkspaceFolders` (the folders Claude can use) with `mode` set to `ro`. In Code this mainly restrains Claude's file tools. Shell commands on the device can still change the folder. In SSH and WSL sessions they are partly limited where Claude Code's sandbox runs, with no enforcement on Windows hosts. If the device or SSH host has Claude Code managed settings, only file tools are limited in Code unless those settings set `parentSettingsBehavior` to `merge`.

**A folder must not change at all.** Use operating system permissions, because `ro` does not guarantee this.

**The folder is the user's home.** Do not list it, since SSH keys and shell start-up files live there. Marking it `ro` is no substitute: a read-only folder that holds Claude's own data, as home does, is enforced in tasks only.

**Code should not read outside its working directories.** Turn on the boolean `blockReadsOutsideWorkingDirectories`, available since 1.46388.1. In every mode, file tools then refuse most reads beyond the session folder and the allowed workspace folders. Weigh these exceptions first:

- Shell commands are only partly limited.
- In their Claude Code settings, users can re-open folders, home included.
- Git configuration, which can hold credentials, remains readable.
- Without `parentSettingsBehavior: merge`, Claude Code managed settings usually take precedence.